**Listing versions gives me activity for the whole store. I only care about `/preferences/formatting.md`. Can I narrow it down?**

Yes, filter by the memory's ID. In Claude Managed Agents memory stores (beta), versions are the immutable records of each mutation, and they belong to the store, which is why the unfiltered history covers everything. Passing `memory_id` restricts the result to one memory. In Python, where `mem` is the memory at that path and `store` is the store:

```python
versions = client.beta.memory_stores.memory_versions.list(
    store.id,
    memory_id=mem.id,
)
for version in versions:
    print(f"{version.id}: {version.operation}")
```

The output starts with the most recent change and works backward. Past versions might be deleted after 30 days, although the recent versions of a live memory are always kept. Export versions through the API if you need a longer record.